**QuickDesign subtitles are a credit per second, so my 8-second clip should cost 8 credits?**

It costs 20. QuickDesign does charge 1 credit per second of source video for auto-subtitling with `quickdesign video subtitle`, which comes to 60 credits per minute, but each call has a minimum of 20 credits to cover infrastructure overhead. An 8 s video and a 15 s video therefore both cost 20 credits.

Above the minimum, the price follows the duration: 30 s costs 30 credits, 44 s costs 44, and 90 s costs 90. The quickdesign skill in anthropics/claude-plugins-community gives the underlying cost on fal.ai, where the subtitle endpoint runs, as $0.03 per minute of source video.